`ANTHROPIC_API_KEY` is the environment variable that the quick-start pattern of Claude for Foundation Models reads its key from. The beta Swift package lets Apple's Foundation Models framework use Claude, and an API key is its development credential:

```swift
import FoundationModels
import ClaudeForFoundationModels

let model = ClaudeLanguageModel(
  name: .sonnet5,
  auth: .apiKey(ProcessInfo.processInfo.environment["ANTHROPIC_API_KEY"] ?? "")
)

let session = LanguageModelSession(model: model)
let response = try await session.respond(to: "Plan a 4-day trip to Buenos Aires.")
print(response.content)
```

The model is wrapped in a session, the prompt is awaited, and the reply's `content` is printed.